Pasted straight into the source file of a crossword-clue generator is the developer's Claude API key, and she wants it gone before sharing the code with a puzzle editor. An Anthropic SDK client can authenticate without any credential appearing in code, in either of two ways.

The first is an environment variable:

```bash
export ANTHROPIC_API_KEY="<your key>"
```

The second is a login through the `ant` command-line tool:

```bash
ant auth login
```

After `ant auth login`, she constructs the SDK client with no arguments, leaving the constructor empty. The editor picks whichever method suits him and runs the same code. These two options are also the standard fix when the Claude API answers HTTP 401 `authentication_error`, the non-retryable error for an invalid or missing API key.